`User-Agent: Claude-Platform` and `Content-Encoding: gzip` are headers on the requests in which the Claude API delivers OpenTelemetry spans to an OTLP endpoint. The user agent appears on every request, and the encoding header marks a gzip-compressed body:

```
User-Agent: Claude-Platform
Content-Encoding: gzip
```

If the endpoint answers a compressed request with `400`, `406`, `415` or `422`, the API sends the same spans again right away uncompressed. It then usually leaves that destination's requests uncompressed for about a day.